**Claude's packages tool as a fix for `pip` failures on a Mac**

Claude's packages tool is the alternative to `pip` when a package won't install in the Mac sandbox of Claude Science (beta). With **Run directly on this Mac** or remote control, code runs in a sandbox that blocks some file names Mac apps use, so `pip` can fail with `Operation not permitted`. PySide6 is one package where this can happen. Ask Claude to add the package with its packages tool.